**Fixing `OAuth callback port <port> is already in use`**

The Claude Code error `OAuth callback port <port> is already in use` means a process is holding the port needed for a remote MCP server's OAuth sign-in callback. The message suggests a command that finds it:

```bash
lsof -ti:<port> -sTCP:LISTEN
```

On Windows, the suggested command is different:

```text
netstat -ano | findstr :<port>
```

Stop the process you find, or wait for it to finish. Then begin the sign-in again, for example by selecting the server in `/mcp`.